**Can I hardcode one beta header into my hand-rolled HTTP client and use it for every Claude Managed Agents request?**

Make it the default, but leave room to override it. Claude Managed Agents is in beta, and each raw HTTP request to one of its endpoints needs a beta header, which opts you in to features that aren't yet part of the standard API. The standard value is:

```
anthropic-beta: managed-agents-2026-04-01
```

The exception is a feature whose own documentation page gives different header instructions. In that case, the feature's instructions take priority over this default, so check them when you add a new call. Developers who use the SDK or the `ant` CLI skip this step, since both set the beta header themselves.